**How far back does the first risk detection check look?**

*We've had agents running on self-hosted Claude Managed Agents for months and are only now starting with risk detection. Is the first run going to work through our entire session history? I'm a bit nervous about the bill.*

It won't cover all of it. The first risk detection check reviews sessions from the last 28 days, so that window is what to size when you think about the initial cost. Each review in it calls Claude Haiku 5.5 through your server's inference provider, which bills you for the calls.

After the first check, a daily check takes over and reviews only new and changed sessions since the last check. If 28 days of sessions looks like too much, an administrator can select fewer agents to review.